# Walkthrough: reaching Claude Code from Telegram on a Max plan

Marco wants to message his running Claude Code session from his phone. The Telegram channel does this: a channel is an MCP server, installed as a plugin, that pushes events into an open session. Channels are in research preview, and the Telegram plugin requires Bun.

Marco is on Max, so he needs no admin. Pro, Max, and Ultra plans get channels without the `channelsEnabled` managed setting. He installs the plugin and saves the bot token that BotFather gave him:

```
/plugin install telegram@claude-plugins-official
/telegram:configure <token>
```

Installation alone delivers nothing, since no channel runs until it is opted in for the session. Putting a server in `.mcp.json` wouldn't do it either. He exits and relaunches with the flag:

```bash
claude --channels plugin:telegram@claude-plugins-official
```

Next comes pairing, which puts him on the plugin's sender allowlist. Marco finds his bot in Telegram and sends it "hi", although any message would work. The bot returns a pairing code, and he enters it in Claude Code:

```
/telegram:access pair <code>
```

His sender ID is now on the list. Discord follows the same routine with `/discord:access pair <code>`.

A friend later asks for access. Before agreeing, Marco considers permission relay, a capability that a channel can declare in order to forward Claude Code's permission prompts. On a channel that declares it, the allowlist controls those prompts too, and whoever can reply can approve or deny tool use in the session. He adds only people he trusts with that decision.